**I'm mocking the Enterprise Frontier Safeguards webhook for tests. What does the body contain, and which field identifies the customer?**

A `user_profile.program_status_updated` event looks like this:

```json
{
  "type": "event",
  "id": "whe_8c1d3e7a2f9b4d6e0a5c7f1b3d9e2a4c",
  "created_at": "2026-11-20T17:02:41Z",
  "data": {
    "type": "user_profile.program_status_updated",
    "user_profile_id": "uprof_011CZkZCu8hGbp5mYRQgUmz9",
    "id": "uprof_011CZkZCu8hGbp5mYRQgUmz9",
    "organization_id": "org_011CZkZBj9RsYd3wNcHvKq6t"
  }
}
```

`data.user_profile_id` names the customer's user profile. The top-level `type` is `"event"`, and the specific event name sits in `data.type`. Don't add a status to your mock, because the real event carries none. Your handler gets the Enterprise Frontier Safeguards (EFS) status by passing that profile ID to `GET /v1/user_profiles/{id}` and reading `programs.efs`, so the tests need a mock for that call as well.